# Case study: merging two plugins into one upload

A Claude Enterprise organization had separate `web-tools` and `data-tools` plugins and wanted to publish them as one through the Plugins API, which only Claude Enterprise organizations can use. Copying both trees into one directory raised four kinds of conflict with the rules for creating a plugin or a version.

**Component names.** Both plugins had a skill named `review`, and two skills cannot share a name, so one became `data-review`. The same uniqueness rule holds among commands and among agents. The two `deploy` commands went into `commands/web/` and `commands/data/`, since a command or agent in a subfolder of `commands/` or `agents/` has the subfolder in its name. The team did not list those subfolders in the manifest, because a file or subfolder that the manifest names directly is the exception to that rule.

**Colliding paths.** One tree had `docs/Setup.md` and the other `docs/setup.md`. Paths that differ only in letter case, Unicode normalization, or trailing dots and spaces cannot both be uploaded.

**Forbidden paths.** Scripts moved from a top-level `bin/` directory to `scripts/`. A file named `a+b.csv` was renamed, because paths allow only letters, digits, spaces, and `_ . - / ( ) ,`. Paths must also be relative and contain no `..`.

**Size and nesting.** The merged tree held 4,100 files, under the limit of 5,000, and stayed below 200 MB uncompressed in total. A path may be 12 levels deep, file name included, and 472 characters long, and a top-level folder wrapping the archive counts toward both. File names stop at 255 characters.

The merge also left one plugin to count against the ceiling of 1,000 plugins in one marketplace, which includes plugins that the API does not list. Anthropic can raise both that ceiling and the file count.